# How to animate your data with Claude Science in Claude

Claude Science adds interactive viewers to Claude, which let you explore scientific results beside your chat. One kind of result is an animation of data over time. You need to have added Claude Science and to be working on a computer.

1. **Start the chat in the right place.** The new version of projects (beta) doesn't offer animations, so open a chat outside the project if you use that version.
2. **Give Claude something that changes.** Either attach data that changes over time or ask Claude to run a simulation.
3. **Ask for the animation.** A plain request works, such as "Animate how these cells close the wound."
4. **Open the result.** Select it in Claude's answer to see it in the viewer.
5. **Move through time.** Play the animation to watch it change and pause it when you want it to stop. To reach a particular moment, drag the slider to that point in time.
6. **Read the details.** Zoom in for a closer look, or point to the data to read its values.
7. **Narrow the view.** Select a name in the legend to hide that part, and use the same action to show it again.

An animation file includes the data that it shows. Check the file before you share the chat, and do the same before you share the animation as a single result.